Two regional offices of an architecture firm host drawing-review agents differently. One uses Kubernetes and routes sandbox traffic through a gateway. The other uses Docker Compose with a hand-written extra Compose file and some mounted files. Both are on 0.15.0 and want one upgrade checklist.

Each office needs its own line item when upgrading self-hosted Claude Managed Agents from 0.15.0 or earlier.

For the Kubernetes office, the condition is `egress.mode: gateway`. With that mode, the sandbox values file (such as `cma-values.yaml`) must name the server's Services. If it doesn't, `helm upgrade` fails.

For the Docker Compose office, the condition is having its own Compose files or mounted files. It must update the earlier Compose paths that those files rely on. If it doesn't, the new stack doesn't find the files.